A termination that belongs to a larger reduction may fall under the federal WARN Act, a state "mini-WARN" law or a local ordinance on mass layoffs and plant closings, and these differ in coverage thresholds and notice periods. A jurisdiction may also require notices at termination, such as state unemployment notices, benefits continuation, or continuation-coverage notices that go beyond federal COBRA. Both kinds of notice are research items that Claude works through under Step 3 of `/termination-review`, a skill in the employment-legal plugin of Anthropic's claude-for-legal repository.